**The tool param type in Go, Java, Ruby, C# and PHP**

The tool param type, which describes a user-defined tool in the Go, Java, Ruby, C# and PHP Claude SDKs, carries the switch for eager input streaming (tool input sent unbuffered and unvalidated on streamed requests). Its spelling varies by language:

```
EagerInputStreaming
.eagerInputStreaming(true)
'eagerInputStreaming' => true
eager_input_streaming:
```

A tool written as a Ruby `BaseTool` sets it differently:

```ruby
tool_options eager_input_streaming: true
```